**`/vendor-check` in Anthropic's Legal Productivity Plugin**

`/vendor-check` looks up the status of the agreements a company already has with a given vendor, searching across the systems connected to Anthropic's Legal Productivity Plugin. It takes the vendor's name:

```
/vendor-check [vendor name]
```

The report covers existing NDAs (non-disclosure agreements), MSAs (master services agreements), DPAs (data processing agreements), expiration dates and key terms. If a business team asks about a new engagement with a vendor the company already works with, the result shows whether a new NDA is needed or the work can go ahead under existing terms.